**Adding a Node-only subpath to the Anthropic TypeScript SDK**

Three things accompany a new Node-only subpath in the Anthropic TypeScript SDK, according to the CLAUDE.md of anthropics/anthropic-sdk-typescript:

1. an entry in the `browser` field,
2. an entry in the hardcoded list in `scripts/utils/postprocess-files.cjs`,
3. parity tests at both runtime and type level, with `tests/tools/node-browser-stub.test.ts` as the example.

The error `<exportName> requires Node.js or a Node-compatible runtime`, where `<exportName>` stands for the export's name, is thrown by each value export of the repository's hand-written browser shims.